A designer is sketching the setup screen for a conference room appliance and asks what it should tell people so they can approve Zoom access. The appliance has no browser and uses Zoom's device flow. The zoom-oauth skill in the partner-built Zoom plugin (anthropics/knowledge-work-plugins) gives two options, both built on values that Zoom returns when the app requests a device code.

In the first, the app directs the person to `verification_uri`, which is `https://zoom.us/oauth_device`, and displays the `user_code` for manual entry. In the second, it directs the person to `verification_uri_complete`, shaped like `https://zoom.us/oauth/device/complete/{CODE}`, where the user code is already prefilled.

Either route ends the same way: the user signs in and allows the app. The design choice is whether people type the code themselves.